**IDs in the Linear GraphQL API**

`issueId` and `teamId` inputs in Linear's GraphQL API accept UUIDs only, since mutations always want UUIDs. The lookups `issue(id:)` and `team(id:)` are more lenient and also take human-readable identifiers as a convenience, such as an issue identifier or a team key. The `linear-api` skill in Anthropic's claude-tag-plugins repository therefore says to fetch the UUID first. These two lookups work with readable identifiers:

```graphql
issue(id: "ENG-123")
team(id: "ENG")
```